**Long comment field last in each item, and the list ends early**

*Meeting transcript, six action items, JSON output from Claude returns one. Each item is `owner`, then a wordy `details` string.*

The position of `details` is the likely cause. In Claude JSON outputs, an array can stop after its first item when each item's last property is long free text, such as a note. Make that property required, allow `null` if the input might lack it, and list a short required property after it. Here is an item schema with the order changed:

```json
{
  "type": "object",
  "properties": {
    "details": {"type": "string"},
    "owner": {"type": "string"}
  },
  "required": ["details", "owner"],
  "additionalProperties": false
}
```

Each item now ends with the short, required `owner`.